# Limiting, backgrounding and kick-starting an agent (Python Agent SDK)

To make an agent stop after a set number of agentic turns, a Python Agent SDK application sets `maxTurns` on its `AgentDefinition`. For an agent that should not block when invoked, the field is `background`, which runs it as a background task. A first user turn can also be submitted automatically through `initialPrompt`, under the condition that the agent is running as the main thread agent. All three fields are optional.

```python
from claude_agent_sdk import AgentDefinition

agent = AgentDefinition(
    description="Reviews pull requests",
    prompt="Report issues in the diff.",
    initialPrompt="Review this PR",
    maxTurns=5,
)
```